January 22, 2027 is the date on which one Claude model leaves the Claude API, Claude Platform on AWS, Microsoft Foundry, and the Anthropic-managed version of Claude Models on Google Cloud. Anthropic gave this date in a changelog notice dated November 23, 2026, and the model being retired on that day across those four platforms is Claude Opus 4.5.